Understanding the current support approach is a crucial step before automating ticket routing with Claude. The investigation looks at how the support team handles routing today and asks:

- Which criteria decide the SLA (service level agreement) or service offering?
- Does routing determine the support tier or product specialist?
- Which automated rules or workflows exist, and when do they fail?
- What happens with edge cases or ambiguous tickets?
- How are tickets prioritized?

Greater knowledge of how humans handle such cases lets a developer work with Claude better on the task.